A client of a brokerage calls a salesperson to ask how the analyst arrived at the new target for a stock and whether it trades cheap against rivals. If the note follows the valuation template in the earnings-analysis skill of Anthropic's earnings-reviewer plugin (financial-services repository), both answers are written out. A comparable-companies passage sets the company's NTM (next twelve months) P/E against the peer median and gives a rationale for a premium, discount or inline valuation. The price target methodology shows the weighting:

```
Our $XXX price target (prior: $XXX) is based on:
- XX% DCF
- XX% NTM P/E of XX.Xx (vs. peers at XX.Xx)
- XX% EV/EBITDA

Implied upside: +XX% from current price of $XXX
```

The salesperson can read off the new and prior target, the percentage given to each method, and the implied upside from the current price.